**Anthropic defines the bash tool, so Anthropic runs the commands?**

*I added bash and the text editor to my Claude API request from Go, expecting both to run on Anthropic's side like web search does. Instead I got a `tool_use` block back. Did I misconfigure something?*

Nothing is misconfigured. Anthropic-defined tools differ in where they execute. Web search and code execution are server-executed, so they run on the server side. Bash and text editor are client-executed: Claude emits a `tool_use` block, and your own code handles it locally.

In the Anthropic Go SDK, `ToolBash20250124Param` and `ToolTextEditor20250728Param` therefore need handling in your tool loop: carry out the request, then return the output with `anthropic.NewToolResultBlock(id, content, isError)` in a user message. `WebSearchTool20260318Param` and `CodeExecutionTool20260120Param` are the server-executed ones.